**Worked example: phasing Claude Design into an Enterprise company**

Priya administers Claude for a software company on the Enterprise plan and wants to introduce standalone Claude Design (claude.ai/design) gradually. The standalone site is closing, but her staging method and the phase sequence follow Anthropic's recommendation.

She switches on "Enable for your organization" under "Claude Design [standalone]", then uses custom roles with the Design capability, found under Artifacts, to decide who has access at each stage.

**Phase 1: design system setup.** Three trusted design leads get access, within the recommended range of 2–4, drawn from both brand and product design so the system reflects brand identity as well as product UI patterns. They create the organization in Claude Design, complete onboarding, upload a codebase and slide decks as brand assets, and check that Claude's designs come out on-brand. They also build product templates that others can start from. Priya waits for a brand-consistency review before continuing.

**Phase 2: design team.** All designers join, stress-test the system on real projects, and suggest refinements.

**Phase 3: product and UX.** Product managers, UX researchers, and adjacent functions gain access for faster prototyping.

**Phase 4: broader organization.** Priya opens access to the whole company, though she could have chosen specific departments instead.

Claude Design sets no strict cap on how many users can be onboarded at once. Priya phases the rollout by choice, to keep quality high and adoption smooth.